Before the workspace setup call, the product manager of a résumé-formatting service wants to know what decisions the admin may face on screen, so that nobody guesses when a question about end users appears.

When an admin creates an Enterprise Frontier Safeguards (EFS) workspace in the Claude Console, the page might ask about the company's end users. The answer isn't a matter of preference. Anthropic defines a test that separates promptable offerings from non-promptable ones, and the admin applies that test to the product.

A **No** answer leads to one more choice. The admin either picks a user profile for the whole application or lets setup create one, which sends Anthropic the answer that was given. The product manager can prepare by running the résumé service through the promptable and non-promptable test in advance and noting whether a whole-application user profile already exists to pick.